Post-game remarks on an online chess club's site are vetted by a volunteer who pastes them into a chat window one by one. A member who writes Python offers to automate this cheaply and needs the path from prompt text to a usable dictionary.

Anthropic's content moderation examples cover it in three steps with the Python SDK. Here `assessment_prompt` is a string holding the remark, the unsafe categories and a demand for a JSON-only reply.

```python
client = anthropic.Anthropic()

response = client.messages.create(
    model="claude-haiku-4-5-20251001",
    max_tokens=200,
    messages=[{"role": "user", "content": assessment_prompt}],
)
text_block = next(block for block in response.content if block.type == "text")
assessment = json.loads(text_block.text)
```

The call sends the prompt as a single user message, and the Haiku model is chosen for its lower cost. The `next(...)` line takes the first text block in `response.content`. Finally, `json.loads` turns that text into the dictionary from which the verdict is read.